Will a running deployment be cut off the moment its tunnel token is replaced? For MCP tunnels on Claude Platform (research preview), the answer is no: cloudflared connections that were already established are not severed, even though the old token becomes invalid. You redeploy the tunnel stack in your network with the newly issued token while the earlier connections drain. The control that starts this sequence is **Rotate token**, on the tunnel's detail page in the Claude Console.